An incident commander once repeated a figure from a chart that turned out not to match the logs. He now asks what gets checked before a picture lands in the thread.

The charts reference in the claude-tag-oncall plugin for Claude Tag tells Claude to run an adversarial re-derivation before anything uploads, working from the raw rows and not from the chart. The pass covers five things:

- every headline number;
- that every coloured interval or gap maps to a stated problem, and every stated problem to a coloured interval or gap;
- that the breakdown sums;
- that one timezone runs throughout;
- that the caption's takeaway is entailed by what the picture shows.

The reference treats a chart in an incident thread as "evidence, not decoration", and this check comes before posting.